**Troubleshooting: a self-hosted Claude Managed Agents server fails after a settings edit**

*Symptom.* After `docker compose restart cma-server`, the command `docker compose ps cma-server` doesn't show `healthy`. On Kubernetes, `kubectl -n cma-server rollout status deployment -l anthropic.com/role=server --timeout=5m` reports a failure.

*Check 1: egress settings with the gateway off.* The egress gateway is the proxy that sandboxes use to reach public hosts. `egress.gateway_enabled` is `false` by default, and in that state any other `egress.*` value prevents startup. Remove those values, or set the flag to `true`, which also lets the server accept `environment_variable` vault credentials.

*Check 2: one MCP host in two forms.* This list stops the server from starting:

```yaml
mcp:
  allowed_hostnames:
    - tools.example.com
    - tools.example.com:8443
```

Keep the bare hostname to allow all ports, or keep one `host:port` entry for each port. Deleting `mcp.allowed_hostnames` altogether leaves the server unable to connect to any MCP server.

*Check 3: an incomplete gateway block.* An enabled gateway has three required settings: `egress.gateway_key_file` (the file with the key that the gateway shows the server), `egress.ca_cert_file` (the PEM certificate of the gateway's certificate authority) and `egress.gateway_proxy_address` (the proxy's `host:port` as sandboxes reach it). Confirm that all three are present.

*Check 4: agent identity enabled by accident.* A single line such as `agent_identity.token_lifetime` is enough to activate agent tokens. From then on the server needs `agent_identity.issuer`, the `https://` URL used as the tokens' `iss` claim, plus one and only one of `key_file`, `key_secret` and `kms_key`. Look for a missing issuer, a missing key location or two locations set together.

On Kubernetes, fix a failure right away, because the old servers keep the old settings only until they restart.